Not every attachment uploaded to Anthropic from an Office app carries an expiry, and the add-in version is one reason. Earlier versions of the Claude for M365 add-in uploaded attached files with no expiry set, and the add-in does not delete files itself. September 15, 2026 was when the add-in started setting one. Under that behavior, a file attached with a Claude account sign-in expires after 28 days, provided Anthropic accepts an expiry for the organization.